A developer for a ticketing platform has one tool that will run any of hundreds of operations. She worries about a mistyped operation name or badly shaped arguments reaching the real API.

The `execute_action` tool in the search + execute pattern, shown by the `build-mcp-server` skill in Anthropic's mcp-server-dev plugin, checks both before dispatching:

```typescript
server.registerTool(
  "execute_action",
  {
    description: "Execute an action by ID. Get the ID and params schema from search_actions first.",
    inputSchema: {
      action_id: z.string(),
      params: z.record(z.unknown()),
    },
  },
  async ({ action_id, params }) => {
    const action = CATALOG.find(a => a.id === action_id);
    if (!action) throw new Error(`Unknown action: ${action_id}`);
    validate(params, action.paramSchema);
    const result = await dispatch(action, params);
    return { content: [{ type: "text", text: JSON.stringify(result) }] };
  },
);
```

It looks up `action_id` in `CATALOG`, the list of available actions, and throws an "Unknown action" error if nothing matches. The loosely typed `params` are then validated against that action's `paramSchema`. After that, the action is dispatched and its result is returned as JSON text.